A transit-planning team wants Claude, in their Slack channel `#route-data`, to read from a public timetable host that needs no login or key. Their administrator, Tomasz, looks through the services he could connect and finds nothing that fits, because he has no credential to enter.

What he needs in Claude Tag is a domain entry, which lets Claude reach a host without a credential in one place. That place can be the **Slack** page, which covers every connected workspace and channel, a workspace's page, or a channel's page. Tomasz opens `claude.ai/admin-settings/claude-tag`, goes to the **Channels** tab under **Claude's access**, and opens the page for `#route-data`. He selects **Add** under **Claude's access** and chooses **Domain**, which sits in the same menu as **Connector**, **Repository**, **Plugin** and **Skill**.